**Handing an app ID and secret to Claude Code**

Gwen is pairing with a colleague over a shared screen. She has just created an app in a vendor's developer portal and holds an ID and a secret, and she would rather not type the secret visibly into a command.

The vendor's service is a remote MCP (Model Context Protocol) server that needs pre-configured OAuth credentials, and `claude mcp add` accepts them as flags:

```bash
claude mcp add --transport http \
  --client-id your-client-id --client-secret --callback-port 8080 \
  my-server https://mcp.example.com/mcp
```

`--client-id` passes the app's client ID. `--client-secret` has no value after it here, because Claude Code prompts for the secret with masked input. `--callback-port` should equal the port in the redirect URI, if Gwen registered one. These OAuth flags apply only to the HTTP and SSE transports. To authenticate afterwards, she runs `/mcp` in Claude Code and follows the browser login flow.